# Questions about tools, compaction and MCP in the Anthropic PHP SDK

**When did compaction arrive?** Version 0.49.0 (2026-09-15) added the `compaction` parameter and signed compaction blocks, in beta. A week later, version 0.51.0 (2026-09-22) gave the tool runner a `compactBeforeNextTurn()` method.

**What changed for web fetch?** Two consecutive releases touched it. The `content_too_large` error code for the web_fetch tool came in 0.48.0 (2026-09-10), and `url_sources` followed in 0.49.0. Version 0.48.0 also served Managed Agents, with auto mode tool permissions and the ability to mount public GitHub repositories in a session without an `authorization_token`.

**Which additions concern thinking?** In beta, 0.49.0 added `thinking_mismatch_allowed` entries to `input_transformations`. Version 0.52.0 (2026-09-28) added a thinking type named `between_tools`.

**Are cache diagnostics still in beta?** No. Version 0.52.0 made them generally available, as `diagnostics` on `Message` and `MessageCreateParams`.

**What was added for the Model Context Protocol (MCP)?** Version 0.51.0 added inline tool definitions and MCP tool-list pinning (beta). For the MCP tunnels beta, version 0.53.0 (2026-09-30) added a `transport` object to Tunnel and began returning the relay `token` in the tunnel create response. The `transport` object is read-only, and the `token` is one-time, so capture it from the create response.

**Was there a PHP-specific change?** Version 0.51.0 added static `with()` constructors to discriminated unions, the types whose variants are distinguished by a tag field.